Sending a `user.message` followed by a `system.message` in one request is normally rejected when a Claude Managed Agents session is idle on pending tool events, the state reported as `stop_reason: requires_action`. The usual accepted position for the system context event is right behind a tool result in that request. One setup makes the pairing with a preceding `user.message` valid too, and that is the use of async tools.